Amina, a coordinator at a refugee support charity, got her organization approved for Claude's charity rate in early spring. A fundraising gala then took over, and she never signed up for Claude. Six weeks later she wonders whether the approval still holds.

Approval for Claude for nonprofits, the nonprofit-priced Team and Enterprise offering, can expire. A person who doesn't yet have a Claude account under the email address used for verification has 30 days from approval to create one. After that window, a new application is required.

Amina missed the 30 days, so she applies again through Goodstack, Anthropic's verification partner. This time she creates her Claude account within the window, using the same email address she verified with. The deadline does not touch teams that are already on nonprofit pricing.